Creating the agent for a crossword-puzzle generator keeps failing with a 400 error. The Go developer copied a tool configuration from an older Claude API project, and one leftover entry switches off fetching web pages so that clues come only from the house word list.

That entry is the problem. Web search and web fetch are not available in Claude Managed Agents on Amazon Bedrock (beta). Naming either tool in the `configs` of the agent toolset, the agent's built-in tools, returns a 400 error even when the entry does nothing but turn the tool off. In Go and C# the field is `Configs`.

Deleting the entry resolves it, and there is no built-in web search or web fetch left to disable. An agent that does need search can get AWS's Web Search Tool, one of the MCP tools offered through Amazon Bedrock AgentCore Gateway.